Organization-level gating is the two-step approval that Claude's Microsoft 365 connector requires on Team and Enterprise plans. In the first step, an Owner of the Claude organization enables the connector at Organization settings > Connectors > Browse connectors > Add "Microsoft 365"; team members have no access until this happens. In the second step, which follows the Owner's action, a Microsoft Entra Global Administrator authenticates individually and grants consent on behalf of the whole organization. Team members can connect only after both steps.